**Can agent turns and tool calls show up as traces next to the rest of our services, or is Managed Agents Console-only?**

They can go to your own tooling. Set up OpenTelemetry tracing for Claude Managed Agents (beta), and a session's turns, model requests, and tool uses appear in your observability platform.

The Claude Console serves a different need. Its session viewer lets you inspect what an agent did in a session without writing any code, which suits a one-off look at a run. Access to that viewer is limited to Developers and Admins, so check your role first. In short, choose OpenTelemetry tracing to bring session activity into the platform you already monitor, and choose the viewer for no-code inspection.